# Code review: creating a telemetry destination on Claude Platform on AWS

**Purpose of the change:** register an OpenTelemetry collector so that it receives spans from every workspace of an organization on Claude Platform on AWS.

**Submitted version**

```bash
curl https://api.anthropic.com/v1/organizations/telemetry_destinations \
    -H 'Content-Type: application/json' \
    -H 'anthropic-version: 2026-10-21' \
    -H "Authorization: Bearer $ANTHROPIC_API_KEY" \
    -d '{"endpoint_url": "https://gateway.example.com", "workspaces": {"type": "all"}}'
```

**Comment 1, host.** This is the address of the direct Claude API. Claude Platform on AWS has a regional host, `aws-external-anthropic.$AWS_REGION.api.aws`. The path after the host stays as written.

**Comment 2, authentication.** Remove the Bearer line. On AWS the request is signed with SigV4, the AWS request-signing scheme. curl does this with `--aws-sigv4`, takes the key pair from `--user`, and sends the session token in `x-amz-security-token`.

**Comment 3, extra header.** Add `anthropic-workspace-id` with the value of `$ANTHROPIC_AWS_WORKSPACE_ID`. Keep `Content-Type` and `anthropic-version` unchanged. Which workspaces the destination covers is set by `workspaces` in the body.

**Comment 4, body.** Approved as it is. `endpoint_url` and `workspaces` make up the minimal body: the first registers the collector's base URL, and `{"type": "all"}` covers every workspace of the organization.

**Revised version**

```bash
curl https://aws-external-anthropic.$AWS_REGION.api.aws/v1/organizations/telemetry_destinations \
    -H 'Content-Type: application/json' \
    -H 'anthropic-version: 2026-10-21' \
    --aws-sigv4 "aws:amz:$AWS_REGION:aws-external-anthropic" \
    --user "$AWS_ACCESS_KEY_ID:$AWS_SECRET_ACCESS_KEY" \
    -H "x-amz-security-token: $AWS_SESSION_TOKEN" \
    -H "anthropic-workspace-id: $ANTHROPIC_AWS_WORKSPACE_ID" \
    -d '{"endpoint_url": "https://gateway.example.com", "workspaces": {"type": "all"}}'
```

The region appears twice in the revision, once in the hostname and once in the `--aws-sigv4` string, and both come from `$AWS_REGION`.